Confirming a test, reading a misuse finding and answering it are separate jobs, and each has its own place in the bucket of a platform running Enterprise Frontier Safeguards (EFS) on Claude Models on Google Cloud (Google managed), a beta feature. Proof that a test request was stored should turn up in minutes under `gs://YOUR_BUCKET_US/slab/`. A finding of possible misuse, called a Safety Case, arrives under `gs://YOUR_BUCKET/review-cases/`. The platform's answer goes back into that same bucket as `gs://YOUR_BUCKET/review-responses/CASE_ID.json`. Write the two Safety Case locations exactly this way, without inserting an organization ID.